**How to run a first task in Claude Cowork**

These steps draw on the best practices in Anthropic's Claude Cowork Product Guide.

1. **Choose real work.** The guide acknowledges a strong instinct to test Claude Cowork on something trivial and advises resisting it, because one real task teaches more than five toy ones.

2. **Say exactly where to look.** A Slack triage request shows how. The guide's illustrative weak prompt is "Find anything important in Slack." Its effective counterpart is: "Check #eng-leads, #exec-staff, and any DMs from Priya or Marcus from the last 72 hours. Surface anything where I was @-mentioned, anything tagged urgent, and anything where a decision is pending on me. Ignore standups and bot posts." It names channels and senders, bounds the time, defines what counts, and lists exclusions. Research requests work the same way: "Summarize what's happening with the pricing project" improves once it names a Drive folder, a Slack channel, a time window, the question to answer and a cutoff date.

3. **Describe the result you want.** State the format (markdown, docx, xlsx, pdf), the length (one page, three bullets, a full brief), the audience (your manager, an exec, your team) and the tone.

4. **Read the output before using it.** Do this before sending, publishing or acting on anything Claude Cowork produces. The guide calls for particular care where numbers, names, citations or financial implications appear, since Claude Cowork accelerates work but doesn't replace your judgment.